**Every dashboard mockup Claude Sonnet 5 builds for me looks alike. I told it "don't use that color" and "make it clean and minimal," and now they all look alike in a new way. What's going on?**

On open-ended frontend and design briefs, Claude Sonnet 5 might fall into one consistent default look. That house style suits some briefs, yet it can fit poorly for dashboards, dev tools, fintech, healthcare, or enterprise apps. Generic corrections like the two you tried tend to move the model onto another fixed palette, so you trade one uniform look for a second one and get no real variety. Two approaches work reliably with Claude Sonnet 5: give it a concrete alternative design spec, or have it propose several directions before it builds anything.